An AI agent that needs expert intelligence on oil, gas, power, or related energy markets can reach it directly through a plugin in the Claude marketplace. That plugin supplies research reports, commentary from analysts in real time, and timeseries data. It carries the name Energy Aspects, after the company whose research and data it opens up, and its listing is at claude.com/marketplace/plugins/energy-aspects.